The AI bill keeps rising, and a finance controller wants to know whether it can come down without cutting people off. ABC Legal, a U.S.-based legal document delivery company, reported that outcome in Anthropic's August 17, 2026 customer story. Its spend climbed as its Claude Managed Agents fleet went live through spring 2026, then started falling in July while usage kept growing, as a result of efficiency work such as moving to cheaper models and trimming tokens.

ABC Legal tracks every dollar of AI spend, broken out by vendor, tool, team and use case. Its approach to cost is deliberate. The company pushes spend toward vertical, operational tools and agents, where return is measurable. Meanwhile it keeps horizontal chat and ideation usage broad, with costs in check.